**Edit**, shown beside each model on the Claude Console's Rate limits page (`platform.claude.com/spending/rate-limits`), is the control for changing a workspace's rate limit. Before clicking it, choose the target workspace in the **Workspace** dropdown menu. For automation there is the Rate Limits API, which can set workspace rate limits from code and can also read the current rate limits of the organization and its workspaces.